# Side by side: the message thread helper in Python and TypeScript

Teams that maintain both a Python and a TypeScript client can use the same SDK helper in each for message threads, a Messages API beta that lets later turns send only their new messages. The behavior matches, and the spelling differs in a few places.

```python
thread = client.beta.messages.thread(
    model="claude-opus-5-6",
    max_tokens=16000,
    cache_control={"type": "ephemeral"},
    system="You suggest recipes.",
    unsupported_request_behavior="continue_unthreaded",
)
thread.send({"role": "user", "content": "I have lentils and rice."})
reply = thread.send({"role": "user", "content": "Make it spicy."})
```

```typescript
const thread = client.beta.messages.thread({
  model: "claude-opus-5-6",
  max_tokens: 16000,
  cache_control: { type: "ephemeral" },
  system: "You suggest recipes.",
  unsupportedRequestBehavior: "continue_unthreaded",
});
await thread.send({ role: "user", content: "I have lentils and rice." });
const reply = await thread.send({ role: "user", content: "Make it spicy." });
```

Here `client` is `anthropic.Anthropic()` in Python and `new Anthropic()` in TypeScript.

| Point | Python | TypeScript |
| --- | --- | --- |
| Package | `anthropic` 2.2.0 or later | `@anthropic-ai/sdk` 1.2.0 or later |
| Settings | keyword arguments | one object |
| Fallback option | `unsupported_request_behavior` | `unsupportedRequestBehavior` |
| Sending a turn | `thread.send(...)` | `await thread.send(...)` |

Constructing the helper sends nothing, and the TypeScript constructor call takes no `await`. The thread is created by the first `send`, about lentils, and extended by the second. In TypeScript, `max_tokens` and `cache_control` keep their underscores, while the fallback option is camelCase.

The optional `cache_control` setting caches each turn. The value `continue_unthreaded` tells the helper to send without `thread` when the API refuses threads, as it may for an organization with HIPAA readiness enabled.